**Code review: is `results_streaming` the right call, or should it be `results`?**

*A pull request I'm reviewing reads Claude API batch output in Ruby through something called `results_streaming`. I was going to ask the author to switch to plain `results`, since we aren't streaming anything to a user. Fair comment?*

Hold that comment, because the author has it right. In the Claude Ruby SDK, `results_streaming` is the method for reading the output of a Message Batch (a group of requests submitted together). There is no `batches.results` method in Ruby to switch to, so the change you had in mind would break the code. Pass the batch ID and iterate with `.each`:

```ruby
client.messages.batches.results_streaming(batch.id).each do |entry|
  puts "[#{entry.custom_id}] #{entry.result.type}"
end
```

Each `entry` holds the outcome of one request in the batch.